The `worker-classification` skill in Anthropic's claude-for-legal employment-legal plugin does not state the law for any jurisdiction on its own. It describes itself as teaching the reasoning pattern for classifying a proposed worker engagement. Every test, factor and carve-out that it applies to the facts must come from verified current research for the applicable jurisdiction rather than from the skill file.